**Calling List Service Account Workspace Members with curl**

List Service Account Workspace Members, a beta organization endpoint of the Claude API, can be called from the shell as follows:

```bash
curl https://api.anthropic.com/v1/organizations/workspaces/$WORKSPACE_ID/service_accounts \
    -H 'anthropic-version: 2026-10-21' \
    -H "Authorization: Bearer $ANTHROPIC_API_KEY"
```

`$WORKSPACE_ID` holds the workspace's ID. Despite its name, `$ANTHROPIC_API_KEY` must contain an OAuth access token with the `org:admin` scope here, because Admin API keys are not accepted.